**We committed .mcp.json to the repo, so Claude Tag should load our MCP servers once it clones, right?**

No. Claude Tag does not load the MCP servers listed in `.mcp.json`, and checking the file into the repository doesn't change that. This differs from `CLAUDE.md` files and skills, which do load from the clone. A session in a Slack channel reaches external services only through the connections an admin set for that channel, and each connection holds the credentials for its service. To give the channel's sessions access to a service you reach through an MCP server in Claude Code, ask an admin to add a connection for the channel.